# Reference card: fields of the `web_fetch` tool definition

In the Claude Messages API, the web fetch tool is declared as an object in the request's `tools` array. It carries a version in `type`, the fixed name `web_fetch`, and any optional settings.

```json
{
  "type": "web_fetch_20250910",
  "name": "web_fetch",
  "max_uses": 10,
  "allowed_domains": ["example.com", "docs.example.com"],
  "url_sources": {
    "client_tool_results": { "type": "none" }
  },
  "citations": { "enabled": true },
  "max_content_tokens": 100000
}
```

| Optional field | Effect |
|---|---|
| `max_uses` | Caps the fetches in one turn. No cap applies by default, and failed fetches use up the allowance. |
| `allowed_domains` | Permits fetching from the listed domains only. |
| `blocked_domains` | Names domains that are never fetched. It cannot appear together with `allowed_domains`. |
| `url_sources` | With `client_tool_results` set to `{"type": "none"}`, URLs found only in client-side tool results are not fetched. |
| `citations` | `{"enabled": true}` turns on citations for fetched content. |
| `max_content_tokens` | Sets the maximum content length in tokens. Longer text is truncated. The limit is approximate and does not cover binary content such as PDFs. |
| `use_cache` | Accepted by `web_fetch_20260309` or later. |
| `response_inclusion` | Accepted by `web_fetch_20260318` or later. |

The sample omits `blocked_domains` because it already has an allow list, and it omits the last two fields because its version predates them.

One exception affects `max_uses`. Resumable Messages, which are in beta, let a turn be resumed with a resumption token. The limit then applies per request, and the whole turn may total more calls than the number set.

Claude Managed Agents include web fetch by default in the agent toolset, without `max_uses` or `citations`.